Before connecting the team's BigQuery service account, a data engineer asks a practical question: if Claude runs code for a Slack request, could the key end up printed in the thread or read by the model?

Claude Tag, Claude working in Slack channels on Team and Enterprise plans, keeps credentials out of the place where work runs. Each channel task runs in an isolated sandbox, one per thread, and that sandbox holds no keys. In an Anthropic-hosted environment, a request to an outside system such as BigQuery crosses Agent Proxy, the network boundary. Agent Proxy checks the request against the organization's rules and attaches the matching credential there. Neither the model nor the sandbox is handed the key. The engineer adds the service as a connection in an access bundle, the set of tools attached to a channel or workspace, and the credential is applied at the boundary.